**`usage` on a run's threads**

`usage` is reported separately by every thread that belongs to a dynamic workflow run in Claude Managed Agents (beta). A thread is a context-isolated event stream with its own conversation history, and a run is a piece of multi-thread work that the session's agent starts. These per-thread figures are what to read for a run's consumption, because the `workflow_run` events themselves, such as `workflow_run.status_ended`, include no usage numbers.